**Q: The user card on our Claude directory dashboard now says "Used a tool" and the number is far lower than before. Did we lose most of our users?**

The drop alone doesn't show that, because the renamed metric counts a narrower group and is usually much smaller than the number the old card showed. **Used a tool**, part of the beta metrics in the Claude developer portal, is the number of distinct Claude accounts that made at least one tool call (`tools/call`) to your MCP server in the last 30 days. An account that only attempted to connect is left out. So is an account that connected and browsed your tools but never called one.